**Giving older students the anchor text as its own document**

When a reading or writing lesson for grades 3–12 reproduces its anchor text, the passage gets a separate document that contains nothing else:

```
from_shared:passage
```

That reference pulls the text from the `shared` content of `lesson.json`. Whether or not the text is reproduced, these lessons call for a `student_materials` document. The additional passage-only document is the one that the ELA reference of Anthropic's `k12-lesson-plan-creation` skill names `source_packet`.